**Worked example: one broken design in a batch of four**

Suppose Claude is running the canva-creator skill from Anthropic's small-business plugin and has generated four Canva designs for Week 1. Each came from an autofill job, which fills a template's fields with the owner's text and photos, and each job returned `status: success` with a `result.design.id`.

The skill does not count that as proof, since a successful job can still contain stock landscape graphics. It has Claude export every design to a permanent PNG, using `POST /exports` or the `export-design` MCP tool, and inspect each one for Canva's default landscape, gray rectangles or lorem-ipsum text. At this Step 6 verification, options A, B and C show real assets and option D does not.

The gotchas file marks this response as wrong:

```
Week 1 designs are ready:
[Option A — real preview]
[Option B — real preview]
[Option C — real preview]
[Option D — Show Image placeholder]
Which one should I use?
```

Its reasoning is that a partial carousel makes the owner doubt the three good designs as well.

The prescribed repair touches only option D. Claude regenerates that design with the correct `asset_id` (the identifier of the uploaded photo), exports it again and checks it again. If the second attempt also fails, Claude asks the owner whether to skip the design, swap the template or try a different photo.

Once all four have permanent, verified previews, they go out together in one grouped response. Grouping triggers Cowork's side-by-side carousel, whereas separate image blocks would render as gray "Show Image" placeholders. A single prompt under the carousel asks which design to keep.